# Retrospective: Three Gaps Left by a Rename-Only Upgrade to `anthropic` Python SDK 1.x

This fictional retrospective follows a team that upgraded the `anthropic` Python SDK from 0.x to 1.x by fixing imports and renamed symbols, then found work remaining.

**Gap 1: a worker failed at startup.** It built `AsyncAnthropicBedrock()` with no region. Version 0.x warned and fell back to `us-east-1`, while 1.x raises `ValueError` at construction. The SDK looks at `aws_region=`, then `AWS_REGION` / `AWS_DEFAULT_REGION`, then the region configured for the boto3 session or `aws_profile`. The team asked the deployment owner for the actual region and set `AWS_REGION`. The same worker fed a dashboard from `amazon-bedrock-invocationMetrics` stream frames. Because 1.x skips them, the dashboard lost its input and the owner had to decide what to do about it.

**Gap 2: one of two header values vanished.** The client set `X-Team` in `default_headers` and `x-team` in `extra_headers`, expecting both lines to be sent. On 1.x the later entry replaces the earlier one whatever the casing. The fix was a single header with a comma-joined value. A `bytes` header value in another module raised an error and was converted with `.decode()`.

**Gap 3: instrumentation was left uncovered.** The service used Sentry, and its tests used `respx`. Tools that patch `httpx`, a group that also includes `pytest-httpx`, `vcrpy` and OpenTelemetry, are covered by an alias to `httpx2`, the fork the SDK now uses. The team put it at the top of the application entry point:

```python
import httpx2
httpx2.alias_httpx()
```

That alias is also the alternative to rewriting `httpx` imports one by one.